**Which credentials feature stops working after self-hosting?**

Before moving a Claude Managed Agents (beta) agent's tools onto your own machines, check what kind of vault credentials its sessions depend on. The credentials your application uses, such as an API key, carry over to a self-hosted sandbox. One kind does not survive the switch from an Anthropic-managed cloud environment: environment variable credentials in vaults, which are a cloud environment feature.